Someone reviewing which hosts a Claude Code plugin might reach can get a partial answer from the JSON validation report. Hosts are listed under `named`, and plugin parts that could reach others are listed under `unread`; a plugin can still contact hosts missing from the list. Both belong to the `hosts` field of `claude plugin validate --json`, which needs Claude Code v2.1.328 or later and is `null` if the run can't produce the lists.